**Q: Where can data from a Claude Tag channel session actually end up, and who on our side controls that?**

From an Anthropic-hosted sandbox, data has two ways out. It can go to hosts that an allow layer covers, and it can go to GitHub through the dedicated GitHub proxy. Requests to any other host are blocked.

Admins control the allow layers. An admin sets the allowed websites on each credential, the allowed domains, and the network access level of the environment that the sessions run on. If you're listing possible destinations for a channel, review all three settings, since a host covered by any of them is reachable, and count GitHub as a separate route.